When a vulnerability scan in Claude Code has produced a report and you want fixes for some of its findings, there are two ways to begin. You can type a request in ordinary words, such as "fix finding F3", naming a finding by its report ID. You can also open the `/claude-security` menu and use its patch option. Either way, you then select the findings to address. That menu option of the Claude Security plugin is called **Suggest patches**.